Overnight, the automated agents at a logistics startup used far more tokens than usual, and Kofi, the developer on call, wants to find the individual run responsible. Because the agents run on Claude Managed Agents, he can break usage out per session with the Claude API's Get Token Usage By Dimension endpoint (`GET /v1/organizations/analytics/usage`). He adds `group_by[]=session_id` to the query. Each row's `group.session_id` then identifies the Managed Agents session that incurred the usage, for example `sesn_0187kPDyNCwibNNvfaPEApCJ`. The field is populated only with that grouping. Usage that happened outside a managed session has a null `session_id`, so Kofi sets that row aside and compares the token counts of the named sessions.

He needs an API key with the `read:analytics` scope or an Admin API key. The endpoint is in beta, and requests from organizations with HIPAA readiness enabled return a 400 error.